**My client retries sending a tool result after a network timeout, then blocks until the session reports idle. Is that pattern OK on self-hosted Claude Managed Agents 0.20.0?**

It can block forever. If the first attempt actually went through, the tool call is already closed and your retry is a repeated answer. Since version 0.20.0, a repeated answer might not be followed by a `session.status_idle` event. The same holds for all three kinds of answer: approving a call, denying it, or sending its result.

Change the client so that it doesn't wait for `session.status_idle` after answering a call that's already closed. Any client that answers tool calls should get this check before you upgrade from 0.18.0 or earlier.